The heuristic audit prompt for Claude Cowork, which asks Claude to score competitor screens, works for four reasons. It names a rubric, Nielsen's ten heuristics plus three custom ones, so scores are comparable. It asks for comparison with the user's own baseline, so every finding is measured against the current product. It requests a clear recommendation, which turns the teardown into a decision rather than a report. Finally, the source files act as evidence, with every score pointing at a frame in the working folder.